Birdwatchers send many large photos to an identification chat on Claude Fable 5.1, and the team lists three ideas for keeping image volume under control. Which should come first?

The order matters because Claude Fable 5.1 has preserved thinking on the Claude API, where removing an image already sent is an edit that costs the reasoning after it.

1. Downscale at ingestion, before the first request carrying the photo. This makes keeping every image in the history affordable, and it is the only option that loses nothing.
2. Return generated or fetched images, such as reference photos a tool retrieves, inside that tool's `tool_result`, where server-side context editing can clear them later without a client edit.
3. Apply a client-side cap on user-turn images only if it is unavoidable; each crossing of the cap is still an edit.